New access token, new expiry, new refresh token: these are the values written to a Claude Managed Agents vault credential when it is rotated after a token refresh. In Go, both tokens are wrapped with `anthropic.String`, and the refresh token sits inside `anthropic.BetaManagedAgentsMCPOAuthRefreshUpdateParams`. The three travel in `anthropic.BetaManagedAgentsMCPOAuthUpdateParams`, chosen through `OfMCPOAuth` on the update union, and the method that applies them is `client.Beta.Vaults.Credentials.Update`.

```go
rotated := &anthropic.BetaManagedAgentsMCPOAuthUpdateParams{
    AccessToken: anthropic.String("xoxp-new-..."),
    ExpiresAt:   anthropic.Time(time.Date(2026, time.May, 15, 0, 0, 0, 0, time.UTC)),
    Refresh: anthropic.BetaManagedAgentsMCPOAuthRefreshUpdateParams{
        RefreshToken: anthropic.String("xoxe-1-new-..."),
    },
}

_, err = client.Beta.Vaults.Credentials.Update(ctx, credential.ID, anthropic.BetaVaultCredentialUpdateParams{
    VaultID: vault.ID,
    Auth:    anthropic.BetaVaultCredentialUpdateParamsAuthUnion{OfMCPOAuth: rotated},
})
```